**Q: I'm confused. I sent a DELETE to remove our service account from the default workspace, got a 200 back, and the account is still a member. Is that a bug?**

It's the expected behavior. A service account can hold an implicit membership in the default workspace, as opposed to an explicit membership row. When you call the Claude API's beta Remove Workspace From Service Account endpoint (`DELETE /v1/organizations/service_accounts/{service_account_id}/workspaces/{workspace_id}`) against that implicit membership, the API returns 200, but the call is a no-op and the membership persists.

The response names the service account and workspace IDs from your request, so it isn't evidence that the membership is gone. If the account had an explicit default-workspace row instead, the DELETE would revert it to the implicit `workspace_user` membership, which also leaves it in the default workspace.